**A relabeled session that still shows the old label**

Gareth, a finance operations manager, sorts sessions by department label. A team's label was changed this morning, yet an idle session still carries the old value, and several other sessions show no labels at all.

He is reading the `tags` field of a Claude Compliance API local session, returned by `GET /v1/compliance/apps/sessions/local`. The field maps each tag key's text to its value's text, and it reflects the tags that the session's latest retained inference call was sent with. A tag change therefore shows only after the session's next call, which explains the idle session.

An empty map has two possible causes. The latest call may have had no tags, as with a call made in a project, or the organization's tags aren't served. Gareth's report needs a group for sessions whose `tags` map is empty.